**New to Cowork here. Where do I go to make a project, and do I have to begin with an empty one?**

To create a classic project in Claude Cowork, find Projects in the left navigation panel. If you have the new look and it isn't there, open your library and select the "Projects" tab. Then click the "+" button, or "New" if that's what you see.

You don't have to begin with an empty project, because there are three ways to create one:

- "Start from scratch" sets up a new folder with instructions and files.
- "Import from project" brings over the files and instructions of an existing Claude chat project.
- "Use an existing folder" takes a folder on your computer as context.

Cowork projects require the latest version of Claude Desktop.